**What should I try when Claude describes my image incorrectly?**

*So I uploaded a photo of a chart, and Claude's reading of it is off in a couple of places. Before I give up, is there a sensible order for troubleshooting this?*

Work through three steps. First, look at the image itself and make sure it is clear, high-quality, and correctly oriented, since low-quality or rotated images can lead Claude to make mistakes. Second, try prompt engineering techniques, meaning changes to how you word and structure the request, to improve the result. Third, if the interpretation is still wrong, report it: flag the output in claude.ai with the thumbs up/down control, or contact the support team at https://support.claude.com/.